Disk space is shrinking on a server at an animation studio. The agent that checks render settings executes its tools on that machine, and copies of what went into and came out of each tool call have accumulated there. The pipeline engineer asks who clears them.

He does. This setup is a self-hosted sandbox in Claude Managed Agents (beta), and the copies of tool inputs and outputs on your own infrastructure are yours to retain or delete. He can pick a schedule that fits the disk.

Hosting the sandbox affects troubleshooting as well. An `agent.tool_use` event can be waiting for your sandbox to return the tool's result. When a session seems stalled on such an event, he should check whether the studio's sandbox has sent the result back.